Olu pointed her agency's email domain at a new organization in Claude for Government. The next day most staff had moved, but a department head and a dozen directory-synced employees had stayed where they were.

Sign-in rules run every time a person signs in. An existing person who now matches a rule pointing to a different organization is therefore moved at their next sign-in, with exceptions that explain what Olu saw.

A Primary Owner of an organization is moved only when they are also a tenant administrator and that organization has another active Primary Owner. The department head is a Primary Owner who doesn't meet both conditions.

Accounts managed by the directory, meaning created or linked through SCIM, are never moved by sign-in rules. Only provisioning rules, which match synced directory groups, move them. Olu needs a provisioning rule for the synced employees' group.